Planning a storage migration for a workspace that uses Enterprise Frontier Safeguards (beta)? Begin with its open Safety Cases, the investigation requests that Anthropic has sent. Answer them all and wait for them to close before the migration starts, because a response file might go unread by Anthropic if its storage is swapped or taken away beforehand. The sequence applies to changing or removing either the safety data bucket or the Case bucket.